**Docusign plugin: envelope and template tools**

The Docusign plugin for Claude includes nine envelope and template tools among the 24 tools on its Claude marketplace page:

- `getEnvelopes`
- `getEnvelope`
- `getTemplates`
- `resolveEnvelopeSendMethod`
- `createEnvelope`
- `createEnvelopeWithDocuments`
- `updateEnvelope`
- `listEnvelopeDocuments`
- `updateEnvelopeTabs`

Eight of these carry the word "Envelope" in their names, and `getTemplates` is the one that names templates.